**Five questions about the top-level `cache_control` field on the Claude API**

Prompt caching lets the Claude API reuse the start of a prompt, up to a position called a breakpoint. In automatic caching the system chooses that position. The snippet below is part of a raw JSON request body.

*Where does the switch go?* It goes on the request itself, beside `system` and `messages`, and not inside any content block. The system sets the breakpoint on the last cacheable block and advances it as the conversation gets longer.

```json
{
  "cache_control": {"type": "ephemeral"},
  "messages": [{"role": "user", "content": [{"type": "text", "text": "<question>"}]}]
}
```

*Will I see an error if the final block can't be cached?* No. The system steps backward to the closest eligible block without reporting it. When no block qualifies, caching is skipped for that request.

*How long does the entry live?* The time to live (TTL) is 5 minutes unless the top-level field carries `ttl: "1h"`, which selects one hour. Whichever TTL applies, the automatic breakpoint occupies one of the 4 breakpoint slots that a request has.

*My last block already has its own `cache_control` marker. Does that matter?* It depends on the two TTLs. When they match, automatic caching is a no-op. When they differ, the request fails with a 400.

*Does the field work everywhere Claude is offered?* It does not. A model or platform that lacks automatic caching rejects the top-level field, and block-level markers are the only caching option there. Confirm availability for your model and platform before depending on it.